The Claude Tag setup page, where an Owner on a Team or Enterprise plan brings Claude into Slack channels, walks through up to four steps in a fixed order. Pairing the Slack workspace comes first. Connecting GitHub is second; it appears only when the organization hasn't installed the Claude GitHub App, and it can be skipped. Buying usage credits is third and appears only when the organization pays by card in US dollars and has no credits. Launching Claude Tag is last.